# Worked example: finding a second Claude Code install on a Mac

Priya installed Claude Code with npm some time ago and later ran the native installer. Multiple installations can cause version mismatches or unexpected behavior, so she takes an inventory. The same commands work on Linux.

She starts by listing every `claude` binary in her PATH, the directories her shell searches for programs:

```bash
which -a claude
```

Had this printed `claude not found`, a `no claude in` line or nothing at all, no `claude` would be on her PATH. It prints several paths. One ends in `.local/share/claude/bin/claude`, and she leaves it alone because it is part of the native install.

Next she looks for the two npm-based installs:

```bash
ls -la ~/.claude/local/
npm -g ls @anthropic-ai/claude-code 2>/dev/null
```

The first command checks for a legacy local npm install. It answers `No such file or directory`, so nothing is installed at that location. The second checks for an npm global install and shows the package.

Before removing anything, she confirms the native binary:

```bash
ls -la ~/.local/bin/claude
```

The output is a symlink into `~/.local/share/claude/versions/`, which means the native install is present. `No such file or directory` would have meant there was none. If the file existed but `which -a claude` had listed neither it nor `~/.local/share/claude/bin/claude`, she would verify her PATH.

Priya keeps the recommended native install at `~/.local/bin/claude` and removes the extra one:

```bash
npm uninstall -g @anthropic-ai/claude-code
```

A legacy local install, had she found one, would be deleted with `rm -rf ~/.claude/local`.